`stop_reason` is an optional `str | None` field on `AssistantMessage`, the Python Agent SDK's dataclass for assistant responses, and it is usually `None`. It is therefore not the place to learn why a turn ended. Read the turn's stop reason from `ResultMessage`, the final result message, which has its own `stop_reason` field.

```python
if isinstance(message, ResultMessage):
    print(message.stop_reason)
```